When you want Claude to control a desktop without handling the tool calls yourself, the SDK can run the loop for you, along with an approval callback that you provide. A driver is still needed, and it can come from a partner or be your own code. This arrangement is offered in Python and TypeScript, in beta, as the SDKs' computer toolset class for `computer_toolset_20260801`, the toolset form of Claude's computer use tool.